Kofi looks after the computers at a community theater. The box office manager wants to add a tool that lets Claude sort the theater's files, and before agreeing, Kofi wants to know what address it talks to, so he will recognize the name if he sees it later.

The tool is Desktop Steward, a plugin in the Claude marketplace, and its page answers him under "What's included." One of the included items is a connector, also named Desktop Steward, and it connects to `relay.desktopsteward.com`. That hostname is the one Kofi writes down. The same list has a second item with a similar name, `desktop-steward`, which is for working with files and paperwork on the user's computer. The plugin as a whole works with the free Desktop Steward app on that computer.